Occasionally a Messages API request or Managed Agents session may have a span that never shows up in the observability platform, and no resend is available for it. A span can disappear before it reaches the configured OTLP endpoint, and the Claude API has no means of sending a lost span a second time. The name for this property of Claude's OpenTelemetry export is best-effort delivery.